Safeguards can stop the Claude Messages API from delivering an automatic summary, and an application that asked for a pause after summarization gets its pause anyway. What arrives is a `compaction` block with no content, so the application continues from its original messages. To learn which policy category applied, when one is given, it reads `stop_details` (C# and Go: `StopDetails`; Java and PHP: `stopDetails`). This outcome of `pause_after_compaction` in beta threshold compaction (`compact_20260112`) is marked by the stop reason `refusal`.